**Worked example: a `patch_written` unit in the Claude Security plugin**

When the Claude Security plugin for Claude Code writes a fix, its Security Lead agent records it as a unit in `patches.json`:

```json
{
  "id": "F1",
  "title": "SQL injection in report export query",
  "status": "patch_written",
  "summary": "The export endpoint interpolated the user-supplied table name into SQL; the patch binds it against the allowlist of exportable tables instead.",
  "claims": {
    "targeted": { "state": "CONFIDENT", "evidence": "one hunk, export.py:88-94, only the query construction moved" },
    "no_new_vulnerability": { "state": "CONFIDENT", "evidence": "the allowlist is the existing EXPORT_TABLES constant; no new input reaches SQL" },
    "behaviour_unchanged": { "state": "CONFIDENT", "evidence": "tests/test_export.py covers all three exportable tables and passes" }
  },
  "untested": false,
  "tests_run": "python -m pytest tests/ -q (41 passed)",
  "reviewed_paths": ["M src/export.py"],
  "attempts": 1,
  "attack_paths": [
    { "kind": "set_aside", "text": "GET /admin/diag?host= reaches subprocess.run with shell=True at admin/diag.py:12; a command injection, pre-existing and unrelated to this finding" }
  ]
}
```

The `summary` gives the root cause and the change in one line. `tests_run` repeats the verifier's test commands verbatim, or reads "none possible: …", and `reviewed_paths` holds the verifier's `REVIEWED_PATHS` in name-status form.

All three claims are present because a written patch needs them; each pairs a `state` (`CONFIDENT`, `NOT_CONFIDENT` or `UNSURE`) with `evidence`. Here `untested` is `false` because the project's own suite covers the code. It would be `true` if no test in that suite exercised the patched code, and an ad-hoc harness built by the verifier would not count.

The single attack path comes from a fresh `scan-researcher`. Its kind, `set_aside`, marks it as pre-existing and unrelated to the finding; the other kinds are `opened` (by the change) and `still_reachable` (the finding's exploit by another route). With no paths reported, the field would be `[]`.

The rendering script `patch_artifacts.py` would exit 1, naming the field, if this unit dropped a claim, had one below `CONFIDENT`, omitted `untested` or `attack_paths`, or held a path that was not set aside.